**Q: I skimmed the DeepIP tool list in the Claude marketplace and got the impression that tools for fetching things outnumber the search tools. Did I read that correctly?**

You did. The DeepIP connector gives Claude ten retrieval and lookup tools, compared with seven search tools. Nine of the ten start with "get": getChunk, getDocumentMetadata, getFileHistory, getFileHistoryDocument, getGermanCaseLaw, getPatentDetails, getPriorArt, getPriorArtDocument and getPtabDecision. The tenth is lookupDocumentsByNumber. The listing describes the connector as able to retrieve patent details and look up USPTO file history and cited prior art, and its sources also include USPTO PTAB decisions and German federal case law. Like the rest of the DeepIP connector, all ten tools are read-only retrieval.